**Server-side behavior in Form.io**

Email notifications, authentication, webhooks, role assignment and form-to-form saves all run on the same layer of Form.io: its actions, which provide behavior on the server side. Setting up any of these five capabilities is therefore a matter of configuring actions. Within the Form.io plugin in the Claude marketplace, the in-depth reference for that configuration work is the skill named formio-actions.